# Self-Check Quiz: Pauses and Endings of Workflow Runs

These questions test Claude Managed Agents (beta). A workflow run executes a program that an agent wrote to coordinate other agents, and "idle" means paused.

**1. The session reaches its budget while a run is working. Which event arrives?**
`workflow_run.status_idle`. The run is paused and hasn't ended.

**2. The agent starts another run after the budget was reached. What state does it begin in?**
Idle.

**3. You remove the budget. Is the run certain to continue?**
No. Raising or removing the budget resumes it and sends `workflow_run.status_running`, except when an interrupt paused it too.

**4. Can you leave the paused run alone indefinitely?**
You can't count on that. Every run has a lifetime limit, which the agent can set when starting the run, and a pause doesn't stop it from passing. Time spent waiting on your client counts as well. A run that reaches the limit ends with an `error` result whose type is `timeout_error`.

**5. That timeout produces `workflow_run.error`. Do you stop tracking the run?**
Not yet. Log the event's `error`, which has a `type` and a `message` that is safe to log. A run that ends in `error` sends this event ahead of `workflow_run.status_ended`, with an identical error. The event can also report a start that the server refused. Whenever it carries a run ID, keep tracking until `workflow_run.status_ended`.

**6. A different run ends with `{"type": "stopped"}`. Who stopped it?**
The event can't tell you. The agent may have stopped it, or the session may have been archived, and your code shouldn't treat those two as the complete list of causes.